A past proposal can act as the template for a new one: a small business owner uploads it along with a memo and photos, and Claude builds and prices the document from those uploads. On that route, sending the proposal for signature is the owner's job. Seventeen connectors, which link Claude to outside tools, support the same proposal work: Apollo, Atlassian Confluence, Canva, Docusign, Google Drive, Microsoft 365, MYOB, NetSuite, Notion, PayPal, Intuit QuickBooks, Square, Stripe, Trello, Xero, Zoho Books, and Zoom. This describes the `/proposal-builder` workflow in Anthropic's Claude for Small Business.